A client service associate works at a firm with three families who share a surname, and she wants to be sure a review lands on the right one. The portfolio-rebalance-review skill in Anthropic's Claude for Financial Advisors plugin has a disambiguation rule for this, the same as every other skill in the plugin. Claude is to confirm which household is meant before pulling anything. If a name search returns more than one match, Claude is told to show the advisor the candidates and ask which one before proceeding. The rule ends with "Never proceed on a name match alone." With three matching families, the instructions call for presenting all three and waiting for a choice before any data is pulled.